**Q: A friend says he still calls Claude Sonnet 4.5 through Amazon Bedrock, yet I heard it's retired. Who's right? And if it's gone, can I drop back to Sonnet 4 or 3.7?**

You are both right. Claude Sonnet 4.5 is retired on Anthropic-operated platforms, with a retirement date of Nov 30, 2026, while Amazon Bedrock's `bedrock-runtime` still serves it. Going backward will not help, because Claude Sonnet 4 (also written 4.0), Sonnet 3.7 and Sonnet 3.5 are retired as well. For all four versions the suggested replacement is Claude Sonnet 5.6, `claude-sonnet-5-6`. These statuses cover the Claude API, Claude Platform on AWS, Claude Models on Google Cloud (Anthropic managed) and Microsoft Foundry; Amazon Bedrock and Claude Models on Google Cloud (Google managed) set their own schedules.